To show how businesses build and run agents on Claude for shoppers, travelers, subscribers and merchants, Anthropic published statements from several of them. Square, Zomato, Wix, Klaviyo and Intuit each describe their work, and Priceline talks about Penny, its travel assistant. Two partners, Visa and Accenture, are represented by statements about collaborating on or building with Anthropic's commerce blueprint. All of these testimonials are in the article "Building commerce agents with Claude."